The label **Private project** stands in for a project's name in the CSV file that claude.ai produces through **Export CSV** on the spend by project or tag page. It appears for any project that isn't open to the whole organization. This matters when the file is used to gather IDs for the beta project tag endpoints, since such a project can't be recognized by its name there.